**Self-test: threads, workflow runs and grading in Claude Managed Agents**

**1. A `session.thread_created` event has `workflow_run_id` set to `null`. What could have created the thread?**
It is either a subagent thread spawned in a multiagent session or an advisor consultation. The thread name `anthropic.advisor` identifies the consultation. Only a thread created by a workflow run has a value in that field, and the value is the run's id.

**2. Which workflow event carries `result`?**
`workflow_run.status_ended` does. The other two status events, `workflow_run.status_running` and `workflow_run.status_idle`, report that the run is running or idle.

**3. Does `workflow_run.error` always mean that a run failed partway through?**
No. The server uses it for an error of a run and also for a start that it refused.

**4. Name the remaining `workflow_run.*` events.**
They are `workflow_run.created`, emitted when a run is created, and `workflow_run.phase_started` and `workflow_run.phase_ended`, emitted as one of the run's phases begins and finishes. That makes seven types in the namespace.

**5. A client sent `user.define_outcome`, which starts a rubric-graded iterate loop. It looks under `workflow_run.*` for the grader's progress and finds nothing. Where should it look?**
Grader progress in an outcome-oriented session belongs to the `span` namespace. The three events are `span.outcome_evaluation_start`, `span.outcome_evaluation_ongoing` and `span.outcome_evaluation_end`.